Failing tasks or a workspace that would not start in Claude Desktop's Cowork on a Windows PC in September 2026 traced back to a change in Windows itself, so reinstalling or restarting Claude made no difference. Local Cowork sessions, third-party inference deployments of Cowork, and third-party Chat sessions with advanced file analysis were hit, while cloud sessions, Claude Code, and the Code tab were spared. The cause was the Windows update of September 8, 2026, including KB5124008. A Microsoft update closed the issue on September 14, 2026, and the remedy is the latest Windows update followed by a PC restart.